A Claude Code plugin subagent can sit in nested folders and still have a short name such as `my-plugin:security`. Files found by scanning `agents/` carry each subfolder in their scoped name, as `agents/review/security.md` does when it loads as `my-plugin:review:security`. Subfolder names drop out when the plugin's manifest names the file directly, through the `agents` field. The entry `"agents": "./custom/review/security.md"` in `my-plugin` gives `my-plugin:security`. Setting that field also means the default `agents/` scan no longer happens.